`Pathname` is one of the value types that the Anthropic Ruby SDK accepts for file upload parameters such as `file:` in `anthropic.files.upload`. Passing it sends the file name, avoids paging a large file into memory, or serves both goals. It needs `require "pathname"` first. Raw contents from `File.read` and `StringIO` objects are valid alternatives. The call returns file metadata that includes an `id`.

```ruby
require "pathname"

anthropic = Anthropic::Client.new
file_metadata = anthropic.files.upload(file: Pathname("/path/to/file"))
puts(file_metadata.id)
```